During a code review at a freight brokerage, Tomás notices that the new sign-in service retrieves whatever client description a connecting app points it to, with no thought given to where that outbound request goes. He suspects a stranger could steer the company's own server into making calls it should never make.

His concern has a name: Server-Side Request Forgery (SSRF), an attack that tricks a server into sending requests on the attacker's behalf. The descriptions being retrieved are Client ID Metadata Documents. The Model Context Protocol (MCP) authorization specification (2026-07-28) treats this under authorization server abuse protection: authorization servers that fetch these metadata documents SHOULD consider SSRF risks. For the details, Tomás's team turns to "Server Side Request Forgery (SSRF) Attacks" in the OAuth Client ID Metadata Document specification and reviews the fetching code against it.